**Q: We use Claude Platform on AWS. Is fetching a Managed Agents deployment the same bearer-token curl against api.anthropic.com?**

The path and beta header are the same, but the host and authentication differ. On Claude Platform on AWS, the Get Deployment request (Managed Agents beta) goes to a regional `api.aws` host and is signed with AWS SigV4:

```bash
curl https://aws-external-anthropic.$AWS_REGION.api.aws/v1/deployments/$DEPLOYMENT_ID \
    -H 'anthropic-version: 2026-10-21' \
    -H 'anthropic-beta: managed-agents-2026-04-01' \
    --aws-sigv4 "aws:amz:$AWS_REGION:aws-external-anthropic" \
    --user "$AWS_ACCESS_KEY_ID:$AWS_SECRET_ACCESS_KEY" \
    -H "x-amz-security-token: $AWS_SESSION_TOKEN" \
    -H "anthropic-workspace-id: $ANTHROPIC_AWS_WORKSPACE_ID"
```

Your region appears twice, in the hostname and in the `--aws-sigv4` string. The access key ID and secret go in `--user`, the session token goes in `x-amz-security-token`, and the workspace ID goes in the `anthropic-workspace-id` header.